**Q: The Zoom plugin's Raw Audio Capture example prints "Audio samples: 500". So it has captured 500 individual PCM samples?**

No. In that Zoom Video SDK for Windows example from Anthropic's knowledge-work-plugins repository, the counter `m_sampleCount` goes up once per callback, so the line marks 500 callbacks. `AudioCapture::OnMixedAudio`, which handles the combined audio of all participants, logs and stores the sample rate and channel count on the first callback, increments the counter on each callback and logs progress every 500:

```cpp
m_sampleCount++;

// Log progress
if (m_sampleCount % 500 == 0) {
    std::cout << "Audio samples: " << m_sampleCount << std::endl;
}
```

The `AudioCapture` destructor locks the mutex, closes the output file if it is open, and prints the final count, the sample rate and the number of channels.